A theatrical costume supplier signed up early for connecting Claude to internal tools, and nobody remembers which generation of the setup is running. Now a developer has a wardrobe-measurements server to attach and wants to know whether to start editing config right away.

Open the MCP (Model Context Protocol) tunnel's page in claude.ai first. A research preview tunnel gives itself away there by any one of three signs:

- a **Beta** badge
- **Beta token** shown on the page
- no **Connect tokens** section

If one of these matches, read Anthropic's guidance on upgrading from research preview before adding another MCP server. Otherwise, follow the normal Claude Enterprise MCP tunnel process: add a route, which maps a name to the server's internal URL, to the tunnel stack, and have an Owner or Primary Owner add a custom connector in claude.ai.